To give a Claude Managed Agents agent its toolset while keeping both web tools off, enable everything by default and then disable the two exceptions by name. The default, including a permission policy such as `auto`, goes in `default_config`, and the exceptions go in `configs`. Both keys belong to the `agent_toolset_20260401` entry, which Python code passes in `tools` to `client.beta.agents.create`.

```python
toolset = {
    "type": "agent_toolset_20260401",
    "default_config": {"enabled": True, "permission_policy": {"type": "auto"}},
    "configs": [
        {"name": "web_fetch", "enabled": False},
        {"name": "web_search", "enabled": False},
    ],
}
```